Actions that never ran because an earlier step failed still need answers when Claude's `computer_toolset_20260801` toolset sends several calls in one turn. Each skipped call gets a `tool_result` with `"is_error": true` and `"toolset_name": "computer"`. The wording is fixed and is distinct from the halt text of the browser use tool: the `content` must be exactly `"Not executed: an earlier computer action in this turn failed."`